An equity research associate asked to review a company summary slide wants to know which numbers and ownership details its lower half is meant to show. In the layout reference of the `/one-pager` command, from the Investment Banking plugin in Anthropic's anthropics/financial-services repository, the bottom-left Key Financials table has four metric rows: revenue (labeled "Rev"), EBITDA, margin and EV/EBITDA. They run across two fiscal-year columns, headed FY24 and FY25E in the template, the second being an estimate.

The bottom-right quadrant is titled Stock Performance / Ownership. It shows a one-year stock chart above a list of top shareholders with percentages; the template illustrates the list with Vanguard, BlackRock and State Street, each at a placeholder "X.X%". On a delivered slide, placeholders such as "$XXB" and "X.X%" must be replaced by real data.